A developer who wants to connect Claude to an external service may find that the company running the service has already built the integration, since providers frequently publish official implementations. AWS, for example, might ship one with tools covering its various services. Authorship is not restricted to providers, though: anyone can create one of these Model Context Protocol (MCP) servers.